Developers who hope to pair a Claude Mythos model with browser or desktop automation from the Python or TypeScript SDK won't find one listed for Claude Platform on AWS. Eleven other models are covered there: three Fable versions (5.2, 5.1, 5), four Opus versions (5.6, 5.5, 5, 4.8), three Sonnet versions (5.6, 5.5, 5), and Claude Haiku 5.5. For each of them, the Messages API on that platform gives beta support to the browser and computer use SDK toolsets.